The Clio plugin is a listing in the Claude marketplace that connects Claude to Vincent, the legal AI agent made by Clio. Once it is added, a user can research the law, analyze court dockets and develop case strategy while drawing on two Clio resources, Clio Library and Clio Docket. The results carry citations that point back to the underlying sources.